An operations developer at a brewery group collects event streams from all of the company's software into one log viewer and wants Claude Enterprise's stream of events there as well. He has a key with what looks like the right permission, yet it isn't working.

The stream he wants is the Activity Feed, part of the Compliance API. The Enterprise Admin API key scope that reads it is `read:compliance_activities`. The Compliance API has three other scopes, `read:compliance_user_data`, `delete:compliance_user_data`, and `read:compliance_org_data`, which cover other records and actions.

All four share one condition: they work only while the Compliance API is on. A key can hold the right scope and still not work when the API is off, so that is worth checking first. An organization owner can select these scopes on a key for their own organization.